**Q: Why do large images cost so many more tokens on Claude Sonnet 5.6 than they did on Claude Sonnet 4.6?**

The limits for each image went up. Claude Sonnet 5.6 allows 2,576 pixels on the long edge and 4,784 visual tokens per image. On Claude Sonnet 4.6, Claude Sonnet 4.5, Claude Sonnet 4 and Claude Haiku 4.5, the caps were 1,568 pixels on the long edge and 1,568 visual tokens. With the higher ceilings, a big image can consume more tokens than before. For a concrete case, an image of 2,000×1,500 pixels takes about 2.5 times as many tokens on Claude Sonnet 5.6 as on those earlier models.